Confusing actual profit with projected profit is the easiest way to give a business owner a wrong tax figure, so Claude shows both numbers with labels:

```
YTD net profit (Jan 1 – Jun 30):   USD 64,000   actual, from the books
Annualized net profit:            USD 128,000   projected, YTD ÷ 6 months × 12
```

The year-to-date (YTD) line is fact, covering January 1 to the close of the last completed quarter. The annualized line is merely an estimate for the whole year, found with `annualized_net = YTD_net ÷ months_elapsed × 12`. The warning and this example come from the tax-season-organizer skill in Anthropic's Small Business plugin.